**Q: I had December 2026 down for the next MCP spec release. Did that move, and who runs these releases?**

SEP-3398, the Model Context Protocol release-cycle proposal accepted 2026-10-14, proposed moving the December 2026 target to March 30, 2027, subject to confirmation in the transition calendar. The late March date creates time to introduce the calendar and readiness milestones while crediting planning already done in August 2026. Each cycle is coordinated by a primary and a secondary release manager. The secondary becomes primary for the following release, so that role prepares a manager to lead, and naming who is responsible for each overlapping cycle avoids an ambiguous handoff. The first primary need not have served as secondary.